`GET /incidents/{id}` returns one PagerDuty incident. The endpoint reference of the pagerduty-api skill in Anthropic's claude-tag-plugins repository specifies which identifier belongs in the path: `{id}` is the incident's alphanumeric ID, which has the form `Q...`. The incident's `incident_number` is a different value and is not what this path expects.

```
GET /incidents/{id}
```